**Cropping product labels from a shelf photo**

Cutting labels out of a large shelf photo with boxes from Claude Sonnet 5.6 can yield crops that are offset. One cause is scale, since the absolute pixel values belong to the resized image the model processed. Pre-resizing the photo or rescaling the boxes resolves that mismatch. Some imprecision can remain because localization is approximate, so the crops should be checked before use. Both points apply to Claude vision's coordinates and bounding boxes on all models.